The Anthropic Terraform provider is in public beta, which means it is pre-release software. It is provided under the user's agreement with Anthropic, such as the Commercial Terms of Service, and under the Beta Services section of the Service Specific Terms. Anthropic warns that, as development continues, there may be breaking changes that require updates to a configuration. Suggestions, bug reports, and feature requests go to Anthropic as GitHub issues on anthropics/terraform-provider-anthropic.